**A colleague told me the Code of Conduct for Anthropic's Rust SDK is based on the Contributor Covenant. Is that true, and which version?**

Your colleague is right. The CODE_OF_CONDUCT.md file in the anthropics/anthropic-sdk-rust GitHub repository, which holds the Anthropic SDK for Rust, closes with an attribution: "This Code of Conduct is adapted from the Contributor Covenant, version 2.1." The word used is "adapted," so the text in the repository is the one to read for this project's rules. It covers the project's commitment to participants, expected and unacceptable behavior, scope, reporting to opensource@anthropic.com, and enforcement by the project maintainers.